Each brand in a cosmetics group keeps a change log page, and its developer fills in security changes by emailing head office to ask what was switched and when.

The Compliance API Activity Feed on Claude Platform supplies those entries. When a security setting changes, the feed copies the activity to every linked organization (each brand, under the group's parent organization) that the setting applies to. The copied types are:

- `org_sso_toggled`
- `org_domain_sso_enforcement_updated`
- `org_connector_domain_guard_updated`
- `org_compliance_api_settings_updated`

A key restricted to one brand's organization returns that brand's copies. There is one exception to copying: if someone changed the setting from one organization's settings page, that organization has the original activity instead of a copy. Copies are not backfilled, so changes from before December 2026 have none.